**I run social for a small project and we've just joined Mastodon. A colleague said the Automations.app Mastodon plugin for Claude only writes posts and threads. Is that all it does?**

No, it covers more than that. According to its Claude marketplace listing, the Mastodon Posts Skills - Automations.app plugin does handle organic fediverse posts and threads, but its 12 Agent Skills also reach into instance rules, visibility, content warnings, alt text and hashtags. The listing further names community calendars, polls, conversations, aggregate performance and moderation planning. An instance here means an individual Mastodon server, which has local rules of its own. So the stated scope runs from drafting through accessibility and discovery to planning for moderation.